Someone who wants a translation of the Contributor Covenant can look at https://www.contributor-covenant.org/translations, and someone with a common question about the code of conduct can consult https://www.contributor-covenant.org/faq. Both addresses are listed under the Attribution heading of the Code of Conduct for anthropics/claude-code-playground, the Anthropic DevRel team's repository of Claude Code setups, skills and demos, whose conduct rules are adapted from the Contributor Covenant.